Picture a Claude Platform agent equipped with a dozen tools that calls on only a couple of them in a typical turn. The definitions of all the idle tools still sit in Claude's context if they are loaded upfront. An agent in this position, with 10 or more tools and most of them unneeded on a given turn, is the case that tool search is built for, because it shrinks the number of definitions loaded at the start.